Priya runs IT for a logistics group with several subsidiaries on Claude. Staff at one subsidiary say they cannot search across the company's connected sources, and she also wants to know whether the parent organization is centrally managed.

The Compliance API answers both questions through `GET /v1/compliance/organizations/{organization_id}/settings`, which returns the settings currently in force. In the `settings` array, the boolean `ask_your_org_enabled` tells her whether members can search across the organization's connected sources. Its admin label is "Ask your org", or the organization's own name for it. The boolean `centralized_management_enabled` reports whether the parent organization is enrolled in Centralized Management. Because that setting describes the whole parent organization, it is returned only to API keys that are not restricted to a single organization. A key restricted to one subsidiary will not receive it.